**Writing `error.message` for a gateway spend limit**

`error.message` is the field of an LLM gateway's `402` error body that Claude Desktop shows in the **Billing issue** card when a user is blocked at a spend limit. It should be short and should name who can raise the limit. The card renders it as plain text, which means that a URL or email address inside it can't be clicked. A clickable HTTPS link belongs in `linkUrl` on the `banner`, which is the notice across the top of the app window.